Farah's queue worker at an online retailer sometimes delivers the same message twice. She has started writing a table of already-rejected asks for more Claude spending so that the worker never turns one down a second time. For denials, that table is unnecessary. In the Claude Enterprise Admin API (public beta, Enterprise plans with usage credits enabled), `POST /v1/organizations/spend_limit_increase_requests/{spend_limit_increase_request_id}/deny` is idempotent on `denied`, meaning that repeating it is safe: denying an already-denied spend limit increase request returns 200 with the existing resource.

The guarantee covers only requests that are already denied. Denying one that was approved returns 400. The approve endpoint behaves differently as well, returning 400 for any request already resolved, so Farah's worker still needs error handling for those paths.